**I've been active in the MCP Governance Working Group. Can I put my own name forward to lead it, or do I have to wait to be picked?**

If you are a WG Member of the Model Context Protocol (MCP) Governance Working Group, you can nominate yourself, or another WG Member can nominate you. Nominations happen when a Lead seat opens, which occurs in three cases: the interim Lead's term runs out, a Lead steps down, or the group agrees to add a seat. Two conditions apply. You must satisfy the Lead requirements set out in MCP's Working and Interest Groups documentation, and the group's leadership has to keep its sponsorship from either one Lead Maintainer or at least two Core Maintainers.